The enrich-lead skill in the Apollo plugin for Claude Code and Cowork is organized as five steps. Step 1 parses the input that the user typed after `/apollo:enrich-lead`. Step 2 enriches the person, and Step 3 enriches that person's company. Step 4 presents the results as a contact card. Step 5 offers the user a choice of next actions.